**I created a `wag` credential and it succeeded. Does that mean my MCP server accepted it?**

No. In Claude Managed Agents, adding a workload authorization grant credential (type `wag`, a beta feature available by request) to a vault never contacts the MCP server. A successful create call therefore tells you nothing about whether the server's authorization server trusts your issuer or will hand your agent a token.

You also can't fall back on the validation endpoint for OAuth credentials, because it has no support for `wag` credentials. Test with a real run: start a session that references the vault and have the agent call one of the server's tools.